**My understanding is that Claude has to show me a Nano Banana edit before it uses it as a Seedance reference in QuickDesign, with only narrow exceptions. Is that correct?**

Yes. This is Gate 2 of the QuickDesign skill, and it applies whenever a banana edit (an image edit made with Nano Banana) feeds into Seedance reference-to-video (R2V). Claude generates the edit, stops, and displays it with a short caption such as "Reference for Seg N — does this match what you want?" It waits for your explicit response and only then runs Seedance R2V. The skill allows a skip in two cases: you have just seen a generated reference in the same turn and said "yapalım" or "go", or you explicitly told the agent in this session "auto-proceed without showing me references".